**When an unsandboxed command needs approval under `blockReadsOutsideWorkingDirectories`, is it always the user who gets asked? I figured bypass permissions mode would skip it.**

Bypass permissions mode doesn't skip it. In a Claude Desktop Code session with no running sandbox, Claude Code asks the user first when a command needs approval under that key, which limits reads outside the working directories.

There is one exception. In Auto mode with the Claude API as your provider, on Claude Desktop 19.39161.0 or later, the safety classifier can approve the command without asking the user. The classifier can do the same in **Plan** mode. If you want Claude Code to ask the user, turn off Auto mode.